# The Five Decisions Behind a Claude Enterprise Rollout

Claude Academy offers a course titled "Deploying Claude Enterprise with Confidence: The five decisions that shape your rollout." Its subject is the set of configuration decisions that determine how Claude works for an organization, and it asks the learner to record each one in a rollout plan.

The course names five decisions:

- Structure & Identity
- Access
- Governance
- Spend
- Visibility

Two properties hold for all five.

**They apply to the whole organization.** Each decision is an organization-wide setting. Making these settings in a Claude Enterprise organization takes Owner-level access.

**They depend on each other.** The five are connected, so a change to one setting can cascade across the others. A person who revisits one decision therefore has reason to check what the change does to the remaining four. The course follows this structure in its sequence: it presents the decisions in the order in which they depend on each other.

A person who plans a Claude Enterprise deployment can use the five names as a checklist of what has to be settled. The rollout plan is where the answers are kept, and Owner-level access is what it takes to apply them in the organization.